Exactness appears twice in the six-item list of the client-side compaction instruction for Claude Fable 5.1, the prompt an application uses when its own code summarizes a long Claude API conversation. Item (3) covers anything asked for, decided, agreed, ruled out, or established as a preference, constraint, or boundary, and requires it "stated exactly." Item (6) covers details that would be hard to reconstruct, namely names, numbers, dates, exact wording, and links or references, and requires them "kept exactly."